Moving a nursery wholesaler's plant-catalog agent to a new release, an admin carries the configuration into the new Docker Compose folder and is denied permission on one root-owned directory. Skipping it looks tempting.

That directory, `agent-identity`, holds the key that signs agent tokens. When self-hosted Claude Managed Agents runs on Docker Compose with agent identity, each upgrade requires copying it to the new Compose directory. The command to use is `cp -a`, and because root owns the directory here, it becomes `sudo cp -a`. One more step follows the copy: the `volumes:` edit the admin made in the old `docker-compose.yml` has to be repeated in the new `docker-compose.yml`. Both steps happen while the old release is still running.